Three small lapses have turned up in a hospital group's purchasing process, and the SOX analyst rated each one as minor. Her manager asks whether they can all be closed as low-priority items.

Not before they are looked at together, according to the audit-support skill in the finance plugin of Anthropic's knowledge-work-plugins repository. It holds that control deficiencies that are not significant individually may be significant in combination, and it calls the exercise deficiency aggregation.

The analyst follows four steps. She identifies all deficiencies in the same process or affecting the same assertion, such as completeness of accounts payable. She evaluates whether their combined effect could result in a material misstatement. She considers whether deficiencies in compensating controls, the controls that mitigate another control's failure, make the other deficiencies worse. Finally, she documents the aggregation analysis and its conclusion for review by qualified financial professionals.